**To limit a Glean search to Google Drive, do I pass `"Google Drive"` as the datasource?**

No, the value is `gdrive`. A datasource is the source app that a document comes from, and the Glean API reference in the enterprise-search skill (Anthropic's claude-tag-plugins repository) says datasource values are lowercase app names. The common ones it lists are `gdrive` for Google Drive, `confluence` for Atlassian Confluence, `jira` for Atlassian Jira, and `slack`, `github`, `gmail`, `salesforce`, `notion`, `linear` and `asana` for the apps of those names. A request body for `/rest/api/v1/search` that covers Confluence and Google Drive looks like this:

```json
{
  "query": "vacation policy",
  "pageSize": 5,
  "requestOptions": {
    "facetBucketSize": 10,
    "datasourcesFilter": ["confluence", "gdrive"]
  }
}
```